A Claude user who knows the name of the service they want to link can type it into a search box, and one who is still exploring can browse by category. Whichever way they look, each result is labeled either Verified or Community, and selecting one opens that connector's page. This happens in the Claude Connectors directory, the catalog of connectors to outside apps and services, where **Discover** is the first thing to select whenever it appears.